Two design choices shape how repository traffic leaves a self-hosted Claude Managed Agents deployment. Credentials are attached by your server as it passes Git traffic along, which leaves the session's sandbox without a copy of the access token. The route from the server to GitHub or another allowed Git host is also direct, so your network has to permit it. Configuring a proxy won't change that route, because Git traffic doesn't use `HTTPS_PROXY`.